An agency bills its clients for chatbot usage, and its invoicing script contains a single constant, 0.10, for input served from the prompt cache. After clients move to newer Claude models, the invoices stop matching actual costs.

The price of a prompt cache read is a percentage of the model's base input price, and the percentage depends on the model:

- 5% on Claude Opus 5.5, Opus 5.6, Sonnet 5.5 and Sonnet 5.6
- 2.5% on Claude Fable 5.1, Fable 5.2, Mythos 5.1 and Mythos 5.2
- 10% on other models

The script needs a per-model lookup in place of the constant. Claude Opus 5.6 reads cost 5% of $4, or $0.20 per million tokens. Claude Sonnet 5.6 reads cost 5% of $2, or $0.10. Claude Fable 5.2 reads cost 2.5% of $8, or $0.20.